**Can an airline support bot that takes open questions from passengers still count as non-promptable?**

It can, on the basis of limited output. Promptable and non-promptable are Claude Platform's classifications for offerings built on Claude, and the typical airline support assistant is non-promptable even though passengers ask questions in their own words. Three things describe that version:

1. Answers are drawn only from your flight data, your policies, and the customer's bookings.
2. Each answer is checked against those sources before it is displayed.
3. Other requests are declined.

A passenger asking about your baggage policy would get an answer checked against that policy, and a passenger asking for a poem would be declined. If your assistant works differently, classify it by what passengers can actually do.